The Claude Science desktop app, Anthropic's standalone application for Claude Science, has closed. Access to it ended on December 16, 2026, and for Enterprise customers it ended on January 8, 2027. Claude Science itself continues as part of Claude: where the old app had to be installed on a computer, the current Claude Science is something you turn on in Claude.